**My root CA and server certificate for a Claude Enterprise MCP tunnel are issued. Can I go straight to `helm install`?**

A few steps of the "Your own server certificate" option come before deployment. Together with an Owner in claude.ai, add the certificate authority (CA) to the tunnel, unless it's already active there. Next, check the server certificate, and stop if the check fails. After it passes, give the certificate to the stack's proxy by replacing the `certificates` block in `values.yaml`:

```yaml
certificates:
  serverCertSecret: tunnel-tls
```

Then create the Secret with that name, from the directory that holds the certificate and its key:

```bash
kubectl -n mcp-tunnel create secret generic tunnel-tls \
  --from-file=tls.crt --from-file=tls.key
```

If your install uses a name other than `mcp-tunnel`, put that name in as the namespace.